**Choosing where an automated Claude Code job runs**

Where a repeated Claude Code job needs to run guides the choice of feature. If a prompt should be scheduled and run on Anthropic infrastructure, it is set up as a routine. If the job has to run in a pipeline of your own, the fit is headless mode. Claude Code in Action, on Claude Academy, covers the two options.